**Why a LiteLLM gateway for Claude for Microsoft 365 must start with a master key**

Every request gets through unauthenticated when a LiteLLM proxy runs without a master key. For that reason, each example configuration that routes the Claude for Microsoft 365 add-ins to Amazon Bedrock, Vertex AI or Microsoft Foundry declares one under `general_settings`, next to a `litellm_settings` block that turns on `drop_params`:

```yaml
litellm_settings:
  drop_params: true

general_settings:
  master_key: os.environ/LITELLM_MASTER_KEY
```

The file holds only a reference to the environment, not the key itself. The value has to exist before this third-party proxy launches, in the variable named `LITELLM_MASTER_KEY`.